**Using agent teammates in split panes. After `/clear`, the plan approval didn't carry over, and a leftover teammate keeps getting refused. Bug?**

No, this follows from a change in Claude Code 2.1.323. Split-pane agent teammates now check that requests come from their team lead. The changelog lists two consequences, and you have hit both. A teammate that outlives its lead has its asks refused, which accounts for the leftover one. Plan approvals also have to be re-sent after `/clear` or `/resume`, so send the approval again whenever you have used either command.